"Identity provider" in Claude Platform OAuth (beta) never refers to Anthropic. It names a service that runs in your own infrastructure and has two jobs: signing short-lived JWTs for your back end, and publishing its public keys as a JSON Web Key Set (JWKS). The `iss` claim of a client assertion, the JWT that authenticates your OAuth app, is this service's issuer.